**Q: I assumed Zoom Phone's monitoring group and outbound calling endpoints would have a plain scope with no suffix, like `phone:read:line_keys` does. Right?**

No. In the granular OAuth scopes reference that ships with the Zoom plugin for Claude (anthropics/knowledge-work-plugins), each endpoint under Zoom Phone Monitoring Groups and Outbound Calling appears with exactly two scopes, one ending in `:admin` and one ending in `:master`. None of them has an unsuffixed form, unlike the Line Keys table, which does list `phone:read:line_keys`.

These scopes share one shape:

```
phone:<action>:<resource>:<admin|master>
```

The action is `read`, `write`, `update` or `delete`. Two examples are `phone:update:monitoring_group:master` and `phone:write:site_outbound_calling_rule:admin`.